"How long can we count on this model staying available?" A product manager for a language-tutoring app asks it during yearly planning. The developer's only answer so far is a wiki note of dates collected from blog posts, covering some of the Claude models that the app calls and missing others.

Anthropic publishes this in one place. The Claude Platform "Model deprecations" page lists the lifecycle status and retirement commitments for every Claude model: https://platform.claude.com/docs/en/about-claude/model-deprecations. Because it covers all Claude models, the developer can replace the wiki note with that link and look up each model in use.

Claude Mythos 5.1 shows what such a commitment looks like. Its status is Active (verification required), it was released September 1, 2026, and its retirement is not sooner than September 1, 2027. That date is an earliest bound. Claude Mythos 5.2 is the current Mythos model.